Badger AI, the AI layer of the Badger Maps field sales platform, is claimed by Badger Maps to eliminate three burdens on sales reps: planning routes by hand, hours of admin work after a long day in the field, and follow-ups that fall through the cracks. The claim appears in the Badger Maps (Standard) listing in the Claude marketplace, under the heading "The old way of field sales is over." It is the vendor's own statement about its product.